A biotech lab keeps its data-analysis add-ons for Claude in a Git repository. A research engineer wants the script that creates new repositories to also register each one with Claude as a collection that staff can install from.

Those collections are plugin marketplaces, and the Plugins API has no call for that step. Creating a marketplace, connecting it to a repository and deleting it all happen in claude.ai. Once the marketplace exists, the script can read it with `GET /v1/organizations/plugin_marketplaces` or `GET /v1/organizations/plugin_marketplaces/{marketplace_id}` (scope `read:plugins`). For an organization marketplace, it can also set the default installation setting with `POST /v1/organizations/plugin_marketplaces/{marketplace_id}` (scope `write:plugins`).

The Plugins API needs an Enterprise Admin API key and serves Claude Enterprise organizations only. Claude Console organizations and organizations with HIPAA readiness enabled cannot use it.